Startup, resume and reconnect paths in a Claude API harness often rebuild the system prompt and the tool list together, and a connector that arrives on request 2 can have the same effect. The message history is identical, yet replayed `thinking` blocks fail the preserved-thinking prefix check, because `system` and `tools` are both part of what it verifies. Storing the prompt and tool text, then resending it after any restart or model switch, resolves the problem. The diagnosis header gives this case the kind `multiple` and the pattern `system_and_tools_changed`.